**I remembered the limit as 500 lines, so my 180-line reference file in an Agent Skill doesn't need a contents list yet, does it?**

It does. The 500-line figure applies to the body of `SKILL.md`, the Skill's main instruction file, which should stay under that length. For reference files the relevant number is 100: any reference file longer than 100 lines should open with a table of contents.

The reason is partial reads. Claude may preview a file rather than take in all of it, and a contents list at the very top still reveals the full scope of what the file covers. Having seen the list, Claude can read the complete file or jump to the particular section the task calls for.